One teacher plan and three group worksheets make up the Word output of a differentiated lesson. They land in the output directory `$OUTPUT_DIR` as `teacher_plan.docx`, `worksheet_group_a.docx`, `worksheet_group_b.docx` and `worksheet_group_c.docx`, accompanied by `.html` and `differentiation.json` working files. A single run of this command produces all of them:

```bash
bash scripts/render_all.sh differentiation.json "$OUTPUT_DIR"
```

The script is part of k12-lesson-differentiation, a skill in Anthropic's anthropics/k12-teacher-skills GitHub repository.